**Briefing: how exam-forecast limits its own claims**

The exam-forecast skill, part of the law-student plugin in Anthropic's claude-for-legal repository, analyzes a professor's old exams to guide study time. Several of its instructions keep a student from reading more into the result than it supports.

*A fixed header.* The skill directs Claude to make this the first line of every forecast, in chat and in the saved file:

```
STUDY NOTES — NOT LEGAL ADVICE
```

The wording is verbatim and may not be left out, reworded or moved. According to the skill, a student cannot ask to have it dropped, since the header is the output's identity and stops the forecast from being taken for a predicted exam or for legal advice.

*A closing caution.* The template's last section, `[UNCERTAIN — framing]`, states that professors vary and rotate, and that a topic stressed in earlier years can lose emphasis when the syllabus shifts. It tells the student: "Treat this as a weighting heuristic for study time, not a prediction. The exam will include surprises."

*Stated limits.* The skill does not predict specific questions, because old exams reveal patterns and not the next prompt. With no prior exams from the professor it cannot forecast, and it falls back to setting out what the syllabus covers. One or two exams are too few to be reliable and are flagged as a thin sample.

*No permission to skip.* The skill describes a forecast as "weighting, not elimination". It does not replace studying the whole syllabus, and it warns that dropping a historically under-represented topic is how students get burned. It also cannot see a change in the professor's focus this year, such as a new case stressed in lectures, unless the student reports it.